**Preinstalling dependencies for Claude Managed Agents sessions**

A 400 response to an environment that combines `limited` networking with a package list means this flag is missing:

```
allow_package_managers: true
```

The package list exists so that dependencies are installed ahead of time and cached from one session to the next. Entries may name exact versions, such as `express@4.18.0` or `pandas==2.2.0`. The managers available are `apt`, `cargo`, `gem`, `go`, `npm` and `pip`, and they execute alphabetically. In Claude Managed Agents, Anthropic's hosted agent harness, this list is the environment's `config.packages` field.